# Troubleshooting: Claude Batch API jobs in the Anthropic Python SDK

The Batch API is the asynchronous path of the Claude API. Requests are submitted together and processed within a 24-hour window at half the token price.

**Answers are attached to the wrong records.** The code probably pairs results with inputs by index. Submission order is not a safe key: in the Claude Cookbook's August 9, 2026 example, ten results came back in a different order than they were sent. Each result carries the `custom_id` given at submission, so build a lookup from it, and test `res.result.type` before touching the message.

```python
messages_by_id = {}
for res in client.messages.batches.results(batch.id):
    if res.result.type == "succeeded":
        messages_by_id[res.custom_id] = res.result.message
```

**The script has no waiting step.** Creating a batch only queues the work. Poll the status before reading results:

```python
while client.messages.batches.retrieve(batch.id).processing_status != "ended":
    time.sleep(10)
```

**An agent's tool loop does not run inside the batch.** This is how the Batch API works. Each batched request is single-shot, and no tool loop happens in the middle of a batch. Batch the one-pass steps of the workflow, such as a first triage or classification of incoming items, and leave the tool-using agent loop outside.

**A user or a deadline was left waiting.** Batches usually finish well before 24 hours have passed, but the window marks an expiry and is not an SLA (a service-level commitment on delivery time). Move user-facing and deadline-bound requests back to synchronous `client.messages.create` calls, and keep the Batch API for work such as nightly evals or data exploration.